Before statements go out to a fund's limited partners (LPs), each one can be checked against the fund's net asset value (NAV) pack. The check consists of recalculating the LP's capital account from the NAV components and flagging whichever lines fail to agree. The Claude marketplace plugin Fund Admin carries out this tie-out through its nav-tieout skill.